**How to review the data handling text drafted with the clinical-trial-protocol skill**

The clinical-trial-protocol skill in Anthropic's anthropics/healthcare repository supplies a template for protocol Section 10.9, Data Handling and Record Keeping, and some of its details depend on the study. Its README describes the output as preliminary and requires professional consultation. A reviewer can work through these steps.

1. **Check the system name.** The template has Claude name the electronic case report form (eCRF) system, with "Medidata Rave" and "REDCap" as examples, or write "TBD". Sites reach it through a secure web browser under role-based access control.

2. **Check the two deadlines.** Both are `[X]` placeholders in the template. For data entry after a visit, the example is 3-5 business days. For responding to data queries, the example is 5 business days.

3. **Confirm the electronic safeguards.** The text should mention secure password-protected servers, encryption during storage and transmission, role-based access with unique user IDs, and automated backups with a disaster recovery plan. It should also require 21 CFR Part 11 compliant audit trails that record all entries, modifications and deletions along with user ID and timestamp.

4. **Confirm the physical safeguards.** Source documents and regulatory documents belong in locked cabinets, with access restricted to authorized site personnel.

5. **Match retention to the product.** As the skill states it, a device study under 21 CFR 812.140 keeps records 2 years after the investigation is terminated or concluded. A drug study under 21 CFR 312.62 keeps them 2 years after marketing application approval or 2 years after the IND (investigational new drug application) is closed. ICH-GCP asks for at least 2 years after the last approval of a marketing application, or longer per local regulations. The exact period comes from the sponsor and is typically 15-25 years.